# Worked example: getting a Mac through brokered sign-in

An administrator at a Claude for Government agency is setting up the Microsoft 365 connector for a member who runs Claude Desktop on macOS. The tenant's Conditional Access policy requires a compliant or managed device, so sign-in has to carry a device-identity claim. Brokered sign-in, which goes through the operating system's account picker, supplies that claim directly.

**First error: `AADSTS900971`.** The Microsoft Entra app registration lacks a redirect URI for macOS brokered sign-in. The administrator adds `msauth.com.anthropic.claudefordesktop://auth` under **Mobile and desktop applications**.

**Second error: `AADSTS7000218`.** On the same registration, **Allow public client flows** still reads **No**. Switching it to **Yes** resolves this code.

**Third error: `AADSTS53003`, shown when Claude calls Microsoft 365.** This code and `AADSTS53000` mean the device policy blocked the call, for one of two reasons. Brokered sign-in may have been unavailable, in which case Claude Desktop fell back to the browser automatically, or the Mac may not satisfy the policy's grant control. The administrator works through both:

1. Meet the macOS broker requirements: the Mac is enrolled in device management and registered in Entra ID, **Intune Company Portal** is installed, and an **Extensible SSO** profile of type **Redirect** pointed at the Microsoft Enterprise SSO plug-in is deployed through device management.
2. Confirm that the device meets the grant control the policy applies (marked compliant, or hybrid joined).
3. Restart Claude Desktop.

Should the error come back after the restart, the member selects **Disconnect** on the connector and then **Connect**.